An investor has a standard question for founders of software tools: does the company rely on its own product for real work? She wants evidence that a team uses what it offers to customers.

For Lazy AI, a platform that uses Claude to build web apps from conversational prompts, Anthropic's case study gives a direct answer. Lazy AI used its own platform to build and maintain its website and its internal tools. The case study presents this as showing the power and versatility of the company's AI-driven development approach. Peter Szalontay, Co-Founder & CEO at Lazy AI, put it this way: “I’ve built personal projects and even a large part of Lazy AI was built on Lazy AI!” The investor can note that the use covered maintenance as well as the initial build, and that “a large part” is the CEO's own description.